**Q: If the token from my `apiKeyHelper` command gets rejected or expires, am I stuck until Claude Code's five-minute cache runs out?**

Claude Code has two triggers that rerun the credential command earlier for requests to the Anthropic API, whether they are sent directly or through an LLM gateway. First, it reruns `apiKeyHelper` when such a request fails with `401` or `403`. Second, on v2.1.246 or later, it reruns the command before sending such a request when the cached output is a JWT that expired after the helper produced it.

Both triggers have the same conditions: the helper's output must be the credential Claude Code sends, and `ANTHROPIC_AUTH_TOKEN` must not be set. If that variable is set, neither rerun applies.